**Leaving room for thinking in a single-letter request**

Claude Fable 5.2 always has thinking on, and Claude Sonnet 5.5 has it on by default. On models in those two groups, the tokens spent thinking draw on the same limit as the answer. A multiple-choice request that once allowed a single token, relying on a prefill (a closing `assistant` message) on a Claude 4.5 or earlier model, needs a limit that fits the entire response once it moves to a model that rejects prefills. The Messages API parameter to raise from `1` is `max_tokens`.